Is the deal ready to call closed? Are conditions being walked past that shouldn't be? What belongs on a schedule of exceptions? A non-lawyer who has not yet had attorney review receives these questions to ask, together with four other items: every condition precedent and its status, anything with weak or missing proof of completion, waivers or side letters for items that won't close in time, and open questions like outstanding counterparty consents or material-adverse-change (MAC) and bring-down risk. Anthropic's claude-for-legal corporate-legal plugin delivers this brief through the closing-checklist skill's certification gate.